**Q: Do files uploaded through the Claude Files API disappear once the request finishes? I assumed zero data retention covered them.**

They stay stored. The Claude Files API is not eligible for zero data retention (ZDR). An uploaded file is retained until one of two things happens: you explicitly delete it, or it reaches its configured expiration.

Persistence is how the feature works, since you upload a file once and reference its `file_id` across many later requests. Finishing a Messages request that used the file does not remove it.

To remove a file that you no longer need, use the delete operation of the Files API. The list operation shows your files, and each file object has an `expires_at` field, which can be `null`.